**Q: Weird one. The same roughly 3,000-token prompt caches on Claude Sonnet 4.6, but after pointing it at Haiku 4.5 we get nothing. Did we break something?**

Your code is probably fine. The minimum cacheable prefix differs by model and isn't monotonic across generations. Sonnet 4.6 needs 1024 tokens, while Haiku 4.5 needs 4096, so a 3K-token prompt clears the first bar and silently misses the second. That prompt would also cache on Claude Opus 5 and Opus 4.8, and wouldn't on Opus 4.6.

A model switch can help as well as hurt. Claude Opus 5 halves the Opus 4.8 minimum, from 1024 to 512 tokens, so prompts that were too short to cache on Opus 4.8 can now create cache entries with no code change.